**Q: I see there's a `policy_attestations` field on beta user profiles in the Ruby SDK. How do I get at it, and how would I take one back after setting it?**

As of Anthropic Ruby SDK 2.18.0 (2026-12-07), both reading and writing `policy_attestations` required passing the beta value `platform-efs-attestation-2026-11-05`. You supply it yourself, because that release stopped the beta user profiles resource from sending a beta value by default.

Each value in `policy_attestations` is an object. To withdraw one, set its value to null.

The eligibility list methods (list, retrieve and download), added in the same release, are the exception. They send `platform-efs-attestation-2026-11-05` themselves, so you don't need to pass it for those calls.